`model_request_failed_error` is an error type that appears on the stream of a running Claude Managed Agents (beta) session, and other failed model requests use it too. With async tools, one cause is that the Messages API refuses async tools for the thread's model or for your organization. First interrupt the agent to end its open scripts. Then create a new session without async tools or, if the model is the cause, with a supported model.